**Can a chat question change records or reveal extra data?**

Lena administers the finance systems at a logistics firm. A junior accountant has asked to add the Embat plugin to Claude, and Lena has two questions: could a badly worded request alter a payment record, and could the accountant end up viewing accounts that are normally closed to him?

The Embat plugin's listing in the Claude marketplace addresses both points through its description of TellMe, the part of Embat that the plugin's ask_tellme tool is named after. The listing says: "TellMe is read-only and inherits your existing permissions, so every reply is scoped to what you can already see." Read-only means that TellMe reads data and does not change it. Inherited permissions mean that the accountant's replies are bounded by the access he already has. These are the listing's own statements about how TellMe works.